Kwame is building an internal dashboard of automated jobs and wants a readable label for the account each job acts as. He has been keeping a spreadsheet that maps IDs to names.

When he creates a federation rule with the Claude API's beta endpoint `POST /v1/organizations/federation_rules`, the `target` object sets the identity that tokens minted through the rule act as. It is currently always a service account, and the request gives its ID and type:

```json
"target": {
  "service_account_id": "svac_01SDCCSbTxrXDpWc1phhtcfK",
  "type": "service_account"
}
```

The `target` in the response repeats those two fields and adds `service_account_name`, which Kwame can display directly. He should check `type` before reading the other fields. The account must already exist in the organization. Workspace membership is not checked at creation, but token exchange is rejected unless the account belongs to the resolved workspace; it is implicitly a member of the default one.